A mobile app for a school district's IT staff renders each Claude security control as "now X, should be Y". Some cards read "now null" and others "should be null", and the team suspects a broken download.

The data is intact. In a Compliance API Security posture control entry, `current_value` is `null` on a manual control, or when no value was read. `desired_state`, the recommended value, is `null` when there is none for that organization. These two excerpts show one case each:

```json
{"id": "oauth_conditional_access", "current_value": null, "desired_state": "Completed"}
```

```json
{"id": "allowed_invite_domains", "current_value": "example.com", "desired_state": null}
```

The card should drop the half of the sentence that has no value. A `null` in `current_value` has two possible causes, so the app should not label it "Off". The control's result is in `rating`, and the reason for it is in `status`.